**No second credential for viewing plugins**

A team that already runs directory reports on a Claude Enterprise organization may want to add plugins and plugin marketplaces to them. Those records sit outside the Compliance API, on the Admin API side of the platform. The team's existing Compliance Access Key can still fetch them directly, provided the Compliance API remains switched on and the key was given `read:compliance_org_data`. The requests go to the read endpoints of the Admin API's Plugins API.